**Worked example: two failed answers about ticket classification metrics**

The Claude Cookbook guide on retrieval augmented generation (RAG), published July 2, 2024, grades its pipeline with an LLM judge that compares each generated answer with a reference answer. Its recorded summary-indexing run used Claude 3 Haiku to answer and Claude 3.5 Sonnet to judge. Two questions on ticket classification with Claude both ended in a false verdict, for different reasons.

**Case 1: reasonable but general.** The reference named two key metrics for a ticket classification system, the 95th percentile response time and the average cost per classification. The generated answer spoke about cost and speed in broad terms and proposed robustness, explainability and adaptability. Claude 3.5 Sonnet allowed that those might be useful but marked the answer incorrect, since the specific metrics were critical elements of the reference and were absent.

**Case 2: right categories, no values.** This reference reported results from a routing example:

| Item | Reference | Generated answer |
|---|---|---|
| Accuracy | 89.01% | `[RESULT_ACCURACY]` |
| Response time | 1.61 seconds | `[RESULT_RESPONSE_TIME]` |
| Cost | $0.0004 per request | `[RESULT_COST]` |
| Name of time metric | 95th percentile response time | average time |
| Name of cost metric | cost per request routing | total cost |

The generated answer correctly identified accuracy, cost and response time as the things measured. It nevertheless supplied placeholder text where the numbers belonged, and it misdescribed two of the three metrics. The judge called it incomplete and partially incorrect.

In both cases the answer stayed on topic and contained sensible material. Claude 3.5 Sonnet failed each one because a critical part of the reference, either a named metric or its value, never appeared.